**Q: Can the Claude iOS app look at pictures?**

Yes. Anthropic listed vision capabilities among the features of the Claude iOS app when it launched on May 1, 2024. There are three ways to give Claude something to look at: use a photo from your library, take a new photo, or upload a file. Anthropic said these options provide real-time image analysis, contextual understanding, and mobile-centric use cases on the go. The app that includes these capabilities is free to download from the Apple App Store for users on all plans.